A person invited by email who accepts editor access can publish a Claude artifact owned by an organization other than their own. The Compliance API marks such publishes in GET `/v1/compliance/activities` so that they can be told apart from publishes by members of the owning organization. The marker is `actor_outside_organization` set to true on the `claude_artifact_published` activity. Because older events lack this field, code that reads it should count a missing value as false.